Replacements for assistant prefill, a final assistant turn the model continues, depend on what the prefill did, since Claude Haiku 5.5 rejects it. Output format moves to structured outputs, or to tools with enum fields for classification. Preambles are avoided by asking for a direct answer in the system prompt. Context reminders go in the user turn. Continuations also move to the user message, for example: "Your previous response was interrupted and ended with `[previous_response]`. Continue from where you left off."